Deciding where each piece of a Claude Code plugin skill belongs follows a simple mapping: utilities to `scripts/`, working code to `examples/`, detailed documentation to `references/`, and core concepts to SKILL.md, which must point to the other three. Anthropic's plugin-dev toolkit calls this arrangement progressive disclosure and includes it in the validation checklist of its skill-development skill.